Size alone can finish a session for good around an upgrade of self-hosted Claude Managed Agents from 0.16.0 or earlier. After a rollback, a stored MCP result over 100 KiB can do it, so hold results to that old limit with `mcp.max_result_bytes` at `102400` until 0.20.0 is certain to stay and server memory can handle 8 MiB results. Event history can do it too when it reaches hundreds of megabytes, at roughly 140 MB for 10,000 turns. Add memory to the servers and lift `limits.max_event_read_bytes` above the session's size.